# Safari skipping buttons and links in Claude artifacts

Buttons and links can be passed over when you press Tab in Safari while working with a Claude artifact. You might notice it at the header of the artifact panel, the panel beside the conversation, where Tab is meant to move through each button. The fix for this Safari behavior is to hold Option while tabbing, which is the Option+Tab shortcut.